Changing thinking settings partway through a Claude API conversation puts a discount at risk, because a cache keeps matching only while those settings are held steady. The discount covers previous turns and the reasoning Claude did in them, which are billed at the cache read rate. No single figure describes that rate, since each model has its own. The feature that provides this billing is prompt caching.